A backend engineer building a virtual music-lesson site asks Claude how students can enter a named room and how each camera feed can be placed into, and removed from, his own page layout. Having used Zoom's web API before, he half expects an answer about creating meetings over HTTP.

The `build-zoom-video-sdk-app` skill in the Zoom plugin (Anthropic's knowledge-work-plugins repository) contains a "Hard Routing Guardrail" marked to be read first. It tells Claude that requests for custom real-time video app behavior, namely topic/session join, custom rendering and attach/detach, are routed to the Zoom Video SDK. It also says not to switch to REST meeting endpoints for Video SDK join flows. The engineer's request covers joining by room name, custom rendering and attaching feeds, so the guidance keeps him on the Video SDK and its `client.join(topic, signature, userName, password)` call.